**Vision: source types and media types**

Vision means that Claude reads images together with text in a Claude Messages API request. Two lists define what's supported:

| Setting | Supported values |
| --- | --- |
| Source type | `base64`, `url` |
| Media type | `image/jpeg`, `image/png`, `image/gif`, `image/webp` |

A `base64` source carries the encoded image inside the request, and a `url` source points to the image's address. Either one goes in an image block in a `user` message's `content` array, next to a text block with the question.